**IT admin here. How do we roll out the Claude desktop app to managed Windows and Mac machines, and what can we control?**

The Claude desktop app supports standard enterprise deployment, with MSIX installers for Windows and PKG installers for Mac. Beyond installation, there are three administrative capabilities. You can control version updates, so that you test and approve them on your own timeline. Managed devices get automatic SSO (single sign-on) authentication. You can also pre-approve which desktop extensions your team can access. Desktop extensions are locally installed and provide access to local file systems, browsers, and native applications. Anthropic's Help Center has setup guides, troubleshooting, and system requirements.